**My order schema says `quantity` has `minimum: 1`. Since I call `client.messages.parse()` with `jsonSchemaOutputFormat()` in TypeScript, a zero can't slip through, right?**

It can. `minimum` is one of the constraints that the Claude API doesn't support in structured outputs, the feature that makes a response follow your JSON schema. The helper doesn't cover the gap either: `jsonSchemaOutputFormat()` in the Claude TypeScript SDK performs no validation of the response, so a violation of an unsupported constraint such as `minimum` goes uncaught.

That is where it differs from `zodOutputFormat()`, which does validate the response. If the lower bound matters to your order logic, you have two options. Define the schema in Zod and use `zodOutputFormat()`, or keep the plain JSON schema and check `quantity` on `parsed_output` in your own code.